**Counting the standing instructions too**

Oksana runs a museum's visitor chatbot. To check how large each request is, she glues the bot's standing instructions onto the front of the visitor's question and counts the result as one message.

The Claude API has a dedicated place for such instructions. A system prompt gives Claude context and instructions, such as a particular goal or role. In a request to `POST /v1/messages/count_tokens`, which counts tokens without creating a Message, it goes in the optional top-level `system` parameter, next to `messages`. The parameter takes a string or an array of TextBlockParam text blocks.

```json
{
  "model": "claude-opus-5-5",
  "system": [{"type": "text", "text": "You are a guide at a maritime museum."}],
  "messages": [{"role": "user", "content": "Where are the ship models?"}]
}
```

The string form, `"system": "You are a guide at a maritime museum."`, is also accepted. The returned `input_tokens` total covers the system prompt along with messages and tools.